# Mock interview: failure handling in a Python agent on message threads

**Interviewer:** Your agent uses the Python SDK thread helper with message threads, the beta Claude API feature enabled by `message-threads-2026-08-12`. A call raises an API error before any response begins. Where is the user's message?

**Candidate:** Dropped. The helper discards the messages given to that call, so I send them again.

**Interviewer:** Now the response arrives with `stop_reason: "refusal"`.

**Candidate:** I get the response, but the helper takes back that call's messages. The next turn starts a new thread from the conversation before the refused turn, and I send a rephrased message. Abandoning a stream after it shows the refusal counts the same way.

**Interviewer:** A stream breaks, and the part that the helper kept ends in tool calls.

**Candidate:** Normally my next message answers them. With a strict tool or a JSON output format, I don't run them. I create a new thread ending with my last message, and I remove the kept `assistant` message from `messages` if `thread.params` ends with it.

**Interviewer:** You enabled compaction at a token threshold, which threads accept on the Claude API, Claude Platform on AWS and Microsoft Foundry. You see `stop_reason: "compaction"` and do nothing special.

**Candidate:** The next turn hits a 404. The helper replays everything with the compaction block, or stops using `thread`. Messages sit before the block, so the API might not store the replay. Then it replays each turn or stops using `thread`.

**Interviewer:** The better path?

**Candidate:** Confirm that the block's `content` isn't `null`, then start a thread from the params whose `messages` is an `assistant` message containing only that block. If the stop reason is `"refusal"`, I include the taken-back messages in my next request.